One setting lives on a tool and the other governs the shape of a whole response, yet on Claude Platform both are handled by the same machinery. A developer who marks a tool with `strict: true` has enabled strict tool use. A developer who sends a JSON schema for Claude's response to follow is using structured outputs. What the two features have in common underneath is a single grammar pipeline.